The Claude Sonnet line improved in two measured steps on Anthropic's SWE-bench Pro subset, a coding benchmark checked by tests, with each model at default effort. Claude Sonnet 4.6 to Claude Sonnet 5 brought 5 more points and a 16% lower cost per solved task. Claude Sonnet 5 to Claude Sonnet 5.5 brought about 10 more points and an 87% lower cost, or 85% lower at Claude Sonnet 5's prices. Outside that subset the second saving is smaller: up to 30% for most work.